Suppose an MCP server would like a `claude-3-sonnet` model for sampling, would accept any Claude model next, and rates speed at 0.8, intelligence at 0.5 and cost at 0.3, where 1 is most important. It expresses all of that in one object:

```json
{"hints": [{"name": "claude-3-sonnet"}, {"name": "claude"}], "costPriority": 0.3, "speedPriority": 0.8, "intelligencePriority": 0.5}
```

The Model Context Protocol names this structure `ModelPreferences`. A client MAY ignore it, and protocol version 2026-07-28 deprecates it under SEP-2577.